Tomasz, a front-end developer, is reading the email-agent demo in Anthropic's anthropics/claude-agent-sdk-demos repository on his own machine. He wants to know what data stands behind each one-click button in the chat.

Each button is an action instance, which the agent creates from an action template, the TypeScript file defining a reusable email operation. The action-creator skill shows an instance as an object with two fields: `templateId` names the template, and `params` holds the parameter values. Its made-up example looks like this:

```
{
  templateId: "send_payment_reminder_acme",
  params: { invoiceNumber: "INV-2024-001", amount: "$5,000", daysPastDue: 15 }
}
```

Here the template is a payment reminder for the fictional ACME Corp, and `invoiceNumber`, `amount` and `daysPastDue` are the values that vary per use. When the user clicks the button, the action runs with these values already filled in.